Nearly half the test cases for a sailing-weather explainer concern fog, and the freelancer auditing them has typed "BUG: unbalanced data" at the top of his report. The explainer calls the Claude API, and someone else wrote its tests.

Anthropic's eval health checklist separates how checks are phrased from how findings are reported. The checks are declarative instructions, but the report to a human consists of observations and suggestions, because the eval's author almost always has context that justifies choices an outsider would flag. An unusual choice is not necessarily a bug. Here the author may have weighted fog on purpose.

The freelancer rewrites the line: "About half the cases are about fog. If that is unintended, consider adding wind and tide cases; if it is deliberate, no change is needed." The measurement stays in the report, and the author decides what it means.